At four in the afternoon, a support agent at a ticketing company posts in Slack that the checkout page breaks for some customers. Dana, the on-call developer, wants work on a fix to begin without retyping the report somewhere else. The Claude Code and Slack integration, which Anthropic released in beta as a research preview on December 8, 2025, covers this case. When a bug report appears or a teammate needs a code fix, a user can tag Claude in Slack, and a Claude Code session is spun up automatically using the surrounding context. Dana replies in the thread, mentions @Claude and asks for a fix. Because the session draws on the surrounding messages, the support agent's description goes along with her request.